Four enterprise-value ratios and one price-to-earnings ratio describe each peer in a comparables analysis. Enterprise value is divided by revenue and by EBITDA, each on a Last Twelve Months (LTM) basis and on an estimated Next Twelve Months (NTM) basis. The P/E ratio is forward only: market cap divided by estimated NTM net income. Together they make the five multiples that the Task 3 valuation workflow of the initiating-coverage skill computes, in the equity-research plugin of Anthropic's financial-services GitHub repository.